**Q: Shouldn't the `max_tokens` check be the very first thing after streaming? I saw a Python Claude tool loop that puts it below the exit branch.**

The placement is deliberate. In a manual streaming tool loop with the Anthropic Python SDK, the check follows the exit for responses without `tool_use` blocks:

```python
tool_uses = [b for b in response.content if b.type == "tool_use"]
if response.stop_reason in ("end_turn", "refusal") or not tool_uses:
    break
if response.stop_reason == "max_tokens":
    raise RuntimeError("tool input truncated; retry with a higher max_tokens")
```

A truncated turn with only text leaves through `break`, because it has nothing to execute. The error is raised only when the truncated turn contains tool calls. That case is the dangerous one under `eager_input_streaming`: the SDK parses a cut-off tool input into a partial object that looks valid, so it must not be run. Retry the request with a higher `max_tokens`.